About 15 minutes should pass between adding a replacement range to a Claude organization's IP allowlist and checking it. The check must use the apps and traffic that will actually move. The beta Admin API allowlist endpoints pick up a change within seconds, so their success proves nothing about other traffic. Leave the old range in place through the wait, the check and the move itself. Only afterward send the write that removes it, `POST /v1/organizations/ip_allowlist`, from an address that remains on the list.